Two tickets land on the desk of a developer who maintains a library system's catalogue assistant. One asks for a settings edit. The other asks to move to newer container images. Both must happen without librarians losing access, and he wonders whether they begin in the same place.

They begin differently. The catalogue tools are reached through a Claude Enterprise MCP tunnel on one Docker Compose host, and the no-gap method there starts a second Compose project before stopping the first. Its first step is to make the change.

For the settings ticket, that means editing the files in `config/` in the install's deployment directory, unless the edit is already done. For the image ticket, he starts at the "Upgrade to a new release" procedure, which verifies and prepares the release and sets the new images before sending him on to the no-gap steps.